**What Claude handles in the unified Claude experience**

The unified Claude experience, in which chat and Claude Cowork share one conversation, covers two kinds of request. Claude can answer a quick question the way it does in chat. It can also take on more complex, multi-step work, including research, reports, spreadsheets, and presentations, and hand that work back as finished files the user can edit. It is available on Pro, Max, and Ultra plans, and on Team and Enterprise plans with **Chat and Cowork unified** turned on.